**Hook signature, and where's the command?**

*What arguments does a hook get in the Claude Agent SDK for Python? I need the shell command before it runs.*

Write the hook callback as an async function with three parameters: `input_data`, `tool_use_id` and `context`. For a `PreToolUse` hook, the details of the call are in the first one. `input_data["tool_name"]` tells you which tool is being called, and `input_data["tool_input"]` holds its arguments. When the tool is Bash, pull the command out with `tool_input.get("command", "")`.

```python
async def check_bash_command(input_data, tool_use_id, context):
    tool_name = input_data["tool_name"]
    tool_input = input_data["tool_input"]
    if tool_name != "Bash":
        return {}
    command = tool_input.get("command", "")
    # inspect command here
    return {}
```